Logs from a courier-dispatch service show something odd: the answer to a "book pickup" request is recorded ahead of the request, and the Rust code then books the pickup anyway. Claude Managed Agents (beta) allows this ordering. The server's `UserCustomToolResult` event can reach the stream before the `AgentCustomToolUse` call that it answers.

The client therefore remembers which calls already have a result. On each result event it records `custom_tool_use_id` in a set and removes that ID from the allowed calls still waiting to run. A guard arm, placed before the general custom tool arm, skips any call whose ID is in the set. With the Rust SDK:

```rust
let mut approved = std::collections::HashMap::new(); // allowed, waiting to run
let mut closed = std::collections::HashSet::new();   // already have a result

// Event = BetaManagedAgentsStreamSessionEvents
Event::AgentCustomToolUse(call) if closed.contains(&call.id) => {}
Event::UserCustomToolResult(result) => {
    approved.remove(&result.custom_tool_use_id);
    closed.insert(result.custom_tool_use_id);
}
```